**New to this, sorry. A teammate's script launches Claude Code with the line below. Where do the session's transcripts end up?**

```bash
CLAUDE_CONFIG_DIR=/srv/tenant-a CLAUDE_CODE_PROJECT_DIR_NAME=work claude
```

They land in `/srv/tenant-a/projects/work/`, along with that session's auto memory. The path has three parts: `/srv/tenant-a` comes from `CLAUDE_CONFIG_DIR`, `projects/` is the directory that Claude Code keeps these under, and `work` comes from `CLAUDE_CODE_PROJECT_DIR_NAME`. Without the second variable, Claude Code would derive that last name from the working directory path. The two must be set together, because `CLAUDE_CODE_PROJECT_DIR_NAME` is ignored when `CLAUDE_CONFIG_DIR` is unset. It must also come from the launching environment, as in this command, and it requires Claude Code v2.1.234 or later.